# From empty workspace to first tool call: stages in the life of an MCP tunnel

This timeline traces an MCP tunnel on Claude Platform, a research preview feature for reaching private Model Context Protocol (MCP) servers, in the order its pieces come together.

**Stage 1: the ground exists.** One or more MCP servers already run in the private network, and a deployment target is ready. Two kinds qualify: Kubernetes, or a VM running Docker and Docker Compose.

**Stage 2: the authentication path is chosen.** The tunnel stack (cloudflared and Anthropic's proxy) must authenticate to the Tunnels API. Programmatic access is recommended and depends on a registered OIDC issuer, permission to manage federation rules, and a federation rule scoped `workspace:manage_tunnels`. Manual setup uses static credentials instead.

**Stage 3: the tunnel is created.** The Claude Console, the API, or the Helm chart's setup hook at install time can each do this. Workload Identity Federation, for programmatic access, is set up at this point.

**Stage 4: credentials arrive.** With programmatic access, the stack mints short-lived API tokens from your identity provider, retrieves the tunnel token, then generates a CA certificate and registers it automatically. With manual setup, you take the tunnel token from the Console, register a CA there, and supply a server certificate it signed.

**Stage 5: Anthropic can connect.** Until a CA certificate is registered, Anthropic stays away from the tunnel. This ordering is why payloads never cross Cloudflare's network unencrypted, though Cloudflare still receives connection metadata.

**Stage 6: a server gets used.** Each exposed server has a hostname like `docs.<your-tunnel-domain>`. Attach it to an agent in the Console or pass it to the Messages API through the MCP connector.